`UserPromptSubmit` is a hook in the Claude Agent SDK for Python, meaning a callback that the SDK runs at a set point. It fires before the prompt reaches Claude and is able to block that prompt. Among the SDK's features it is the closest structural match to `@input_guardrail` in the OpenAI Agents SDK. It has a limitation: as of March 9, 2026, a blocked prompt left `ResultMessage.result` as an empty string, and the caller did not receive the block reason.